**The 1,000-2,000 word system prompt**

A system prompt of around 1,000-2,000 words is expected to describe the agent's role and expertise in detail, list 5-8 responsibilities and walk through 8-12 process steps. It also sets quality standards, defines an output format and covers 3-5 edge cases. In the length guidelines of the System Prompt Design Patterns guide, shipped with the plugin-dev plugin in anthropics/claude-plugins-official, a prompt of this size and content is the Standard Agent.